Can Anthropic read a transcript through the role it uses to store one in your Enterprise Frontier Safeguards (EFS) S3 bucket? It can't: that IAM role writes under `transcripts/` and lists and permanently deletes files there, and reading is excluded. CloudTrail shows which job a session was doing through its source identity, for example `anthropic-efs-transcripts-removal`. You get this role even if the bucket holds no transcripts yet, because every EFS setup includes all seven roles so that its contents can change later without a setup update. In the Terraform file it is the `transcripts` role.